**Why remote session transcripts outlast a 30-day window in Claude Enterprise**

Six years is how long activity feed events and transcripts of remote sessions, meaning those that ran on Anthropic's servers, are retained for a Claude Enterprise organization. Choosing a short window, even the 30-day minimum, shrinks the history members keep without shortening that period. The reason is that this data belongs to the Compliance API's separate retention model rather than to the organization's custom retention setting. The exception is local Cowork and Claude Code session transcripts, which do take a finite custom window and fall back to six years when none is set.